A bakery chain's ordering tool uses an agent to produce a waste report after closing each day. The job was held from Monday to Wednesday during a till-system swap and resumed on Thursday at noon. The owner refreshes the page, expecting the three missing reports.

They won't come. The job is a Claude Managed Agents scheduled deployment, which creates an agent session at each cron firing (beta header `managed-agents-2026-04-01`). Triggers missed during a pause are not backfilled. Unpausing with `POST /v1/deployments/{deployment_id}/unpause` resumes from the next scheduled occurrence, which here is Thursday evening.

If a report is wanted sooner, a manual run creates a session immediately. In the Python SDK:

```python
client.beta.deployments.unpause(deployment.id)  # resumes at the next occurrence
client.beta.deployments.run(deployment.id)      # one session right now
```